**Q: So I'm about to run the setup script for the Sentry autofix quickstart. What will it create, and will it need anything from me?**

In the `anthropics/claude-quickstarts` Sentry autofix project, the order is:

```bash
ant auth login
npm install
./agents/setup.sh
```

The script runs `ant apply --yes agents/issue-fixer`, which creates or updates the Claude Managed Agents agent, environment and vault. Their IDs are written to `claude-lock.json`, and the app reads them from there. If the vault has no credential for `https://mcp.sentry.dev/mcp`, the script goes on to run the Sentry login. That first run waits for you to give consent in a browser, so run it in your own terminal or give the command a long timeout.